**Who owns the security tailoring of a Claude Enterprise MCP tunnel deployment on Kubernetes, Anthropic or us?**

You do. The steps for deploying the tunnel chart give you a reference deployment, and fitting it to your organization's security requirements is your responsibility.

The setup includes points where your choices matter. The proxy doesn't authenticate its caller, and the chart's NetworkPolicy blocks ingress to the pods only if your cluster's network plugin enforces it, so confirm that it does. You can also narrow the addresses that the proxy reaches with an `allowed_ips` list under `upstream`, and you review the rendered manifests before installing.